**Getting a Claude Code teammate's definition back without restarting the lead**

Restoring a teammate's subagent definition doesn't require ending the lead session of a Claude Code agent team. If the definition was dropped because its folder has no saved trust, run `claude` once in that exact folder and accept the trust dialog there. The `--debug` log tells you which folder it is. The change takes effect on the next occasion that Claude Code brings the teammate back, when the definition is applied again. This procedure resolves the untrusted-folder form of the notice `Its agent definition was not restored`.